Over a long weekend, Zofia's batch-processing sessions send a progress note after every file to one session that is set to park incoming notes. On Monday she lets them through and finds that the earliest ones are missing.

She ran into a limit in Claude Code's cross-session messaging, the feature that delivers text from one of your sessions to another. Her receiving session had `crossSessionInbound` set to `hold`, which shows a notice for each message without delivering it and releases the held messages if an `accept` later applies. Claude Code holds at most 100 messages, and past that it drops the oldest.

Held messages therefore don't work as a complete log. Zofia can ask the sending sessions for fewer, summarized updates, or set `crossSessionInbound` to `accept` so that each message is delivered to Claude.